A 400 response from Claude Sonnet 5.6 can trace back to settings that tune how output tokens are picked. Such settings are called sampling parameters, and Anthropic names them as a possible cause of 400 errors for `claude-sonnet-5-6`. An application that carries them over from an earlier Claude model should have them reviewed during the move, using the "Request requirements" portion of the Claude Sonnet 5.6 migration guide as the reference.